Application code that needs the functionality of a Model Context Protocol (MCP) server requires something to carry its communication with that server. For example, a command-line program might need the server's list of tools to pass to Claude, or might need one of those tools executed. The component that bridges the application logic and the server in this way is called the MCP client.